Seeing a latency eval assembled for a sample agent, in code that runs, is one way to learn how to evaluate response time on the Claude API. An eval is an evaluation, and latency is how long the model needs to process a prompt and produce output. A runnable notebook that does this exists in the Claude Cookbook under the title "latency optimization on the Claude API". Its address is https://platform.claude.com/cookbook/latency-optimization-latency-optimization.